**Q: AWS shop here. There's one AWS client for Claude in the PHP SDK and it covers everything, correct?**

No, there are three, and each one matches a different way of reaching Claude through AWS. The Anthropic PHP SDK maps them like this:

| How you reach Claude | PHP class |
|---|---|
| Amazon Bedrock (`bedrock-mantle`) | `Anthropic\Bedrock\MantleClient` |
| Amazon Bedrock (`bedrock-runtime`) | `Anthropic\Bedrock\Client` |
| Claude Platform on AWS | `Anthropic\Aws\Client` (beta) |

The class with `Aws` in its namespace is the client for Claude Platform on AWS, and the two Bedrock clients live under `Anthropic\Bedrock`. Find out which of the three offerings your team uses, then pick the class from that row.